The head of a legal department asks the company's Claude Enterprise admin a simple question: which of the packaged workflows, like contract review, do her lawyers actually run, and what does each run cost? The admin had been guessing from conversations in the hallway.

The answer is in the Skills view in Claude Enterprise Analytics. A skill represents a repeatable workflow, and this view lists users, cost per use and total uses for every skill in the organization.

The admin filters by group to see only the legal team's skills. Filtering by product surface is also possible, to narrow the list to one Claude product. When the department head wants the figures in her own spreadsheet, the admin exports the skills table to CSV from the Skills view.